An e-commerce team lets Claude Code work on cloud infrastructure, including jobs on a schedule. The developer maintaining its activity archive reasons that anything in the cloud should show up at `/v1/compliance/apps/sessions/remote`, and spends an afternoon hunting for a bug when it doesn't.

The archive code is fine. In the Compliance API for Claude Enterprise organizations, "remote session" is narrower than "runs in the cloud". The remote session endpoints return sessions from four origins only: Cowork, Claude Tag, Claude Duet, and the new projects experience.

Claude Code cloud sessions, Claude Code cloud scheduled tasks included, are not remote sessions, and the session endpoints do not return them. One exception applies: a cloud session that belongs to a project in the new projects experience counts as remote. Sessions in that experience carry the `product_surface` value `claude_projects`, and their coverage is in beta.